**I wrote a check in my MCP client that rejects a completion result when `total` doesn't equal the length of `values`. A server keeps failing it. Is the server broken?**

Your check is the problem. Under the Model Context Protocol (MCP) 2026-07-28 schema, `completion.total` in a `CompleteResult` (the server's result for a `completion/complete` request) is the total number of completion options available. It can exceed the number of values actually sent in the response. This result is valid even though it carries three values and a total of ten:

```json
{
  "resultType": "complete",
  "completion": {
    "values": ["python", "pytorch", "pyside"],
    "total": 10,
    "hasMore": true
  }
}
```

The field is also optional, so your client has to accept results that have no `total` at all.